**If I build on the Claude Agent SDK, do I have to write my own file and shell tools? And what stops the agent from running whatever it likes?**

The tools are already there. The Claude Agent SDK ships with Claude Code's built-in tools, which can read files, write them, edit them, run commands, and search the web. On your second worry, the SDK also carries over Claude Code's permissions. Permissions let you control which tools are allowed to run automatically and which ones must be approved first. You could, for instance, want reading to proceed on its own while commands wait for approval, and permissions are the feature that draws that kind of line. Both capabilities are part of the SDK, which you program in Python or TypeScript.